**Sending version, beta and workspace values when retrieving an agent**

A request that retrieves a Managed Agents agent from the Claude API can carry a version string, a list of beta values and a workspace ID, all as HTTP headers. The version string travels in `anthropic-version`, the array of AnthropicBeta values in `anthropic-beta`, and the workspace ID string in `anthropic-workspace-id`. These are the three headers listed for the beta Get Agent endpoint, `GET /v1/agents/{agent_id}`, and all of them are optional in its parameter list.